# How to parse a `SKILL.md` file in an Agent Skills client

Every skill in the Agent Skills standard is defined by a `SKILL.md` file with two parts: YAML frontmatter between `---` delimiters, followed by a markdown body.

```markdown
---
name: pdf-processing
description: Extract PDF text, fill forms, merge files. Use when handling PDFs.
---
The skill's instructions go here.
```

1. **Locate the delimiters.** Find the opening `---` at the start of the file, then the closing `---` after it.
2. **Parse the YAML between them.** Extract `name` and `description`, which are required, along with any optional fields.
3. **Retry when the YAML fails.** Skills written for other clients sometimes hold technically invalid YAML that those clients' parsers happen to accept. Unquoted values with colons are the most common case:

   ```yaml
   description: Use this skill when: the user asks about PDFs
   ```

   Consider a fallback that quotes such values or turns them into YAML block scalars, then parses again. It costs little and improves cross-client compatibility.
4. **Take the body.** It is everything after the closing `---`, trimmed.
5. **Save a record.** The minimum is `name`, `description` and `location`, where `location` is the absolute path to the `SKILL.md` file. An in-memory map keyed by `name` gives fast lookup at activation.
6. **Derive the base directory when needed.** It is the parent directory of `location`, and it serves to resolve relative paths and enumerate bundled resources. For `/home/user/.agents/skills/pdf-processing/SKILL.md` it is `/home/user/.agents/skills/pdf-processing`.

Disclosure follows parsing. The client tells the model which skills exist without loading their full content, which is tier 1 of progressive disclosure, the strategy of loading skill content in stages.